A new assistant professor has a promising idea but no clear sense of how to argue that it matters, so he opens Claude with Anthropic's bio-research plugin installed. The plugin's Optimization Function Selection skill tells Claude to begin Phase 1, project categorization, with three questions. The first asks for the primary goal, with options A/B/C/D: understanding how biology works, enabling new experiments or capabilities, solving a practical problem, or something else. The second asks what success would look like in 3-5 years. The third asks who cares if the project succeeds. The answers matter because different types of projects should be evaluated by different metrics. Claude and the user then select the right optimization function, the metrics for judging the project, together and position the work for maximum impact.